**Quick type check for Go: what do `Trigger`, `Keep` and `ClearAtLeast` each expect on the clear-tool-uses edit?**

On `anthropic.BetaClearToolUses20250919EditParam`, the Claude API's beta edit for clearing old tool results, the Anthropic Go SDK uses two shapes. `Keep` is a plain struct, `anthropic.BetaToolUsesKeepParam`. `ClearAtLeast` is also a plain struct, `anthropic.BetaInputTokensClearAtLeastParam`. `Trigger` is the only union of the three: its type is `anthropic.BetaClearToolUses20250919EditTriggerUnionParam`, a wrapper in which you set a variant such as `OfInputTokens`.

```go
Trigger:      anthropic.BetaClearToolUses20250919EditTriggerUnionParam{OfInputTokens: &anthropic.BetaInputTokensTriggerParam{Value: 30000}},
Keep:         anthropic.BetaToolUsesKeepParam{Value: 3},
ClearAtLeast: anthropic.BetaInputTokensClearAtLeastParam{Value: 5000},
```

The plain structs take `Value` directly, and the trigger's `Value` sits one level down. The request also needs the `context-management-2025-06-27` beta.